Deleting a review case from an Enterprise Frontier Safeguards (EFS) bucket on Amazon S3 does not remove it right away. The object survives as a noncurrent version, as it does after replacement or expiry, and only deleting every version gets rid of it at once. This keeps the earlier versions of a case readable. A review summary's noncurrent version is held 3 days at most; for other review files the period equals the value of `review_expiry_days` in Anthropic's Terraform setup.